Changing the number of rounds or the size of later waves in a math-proof run is done by putting tokens such as `MAX_ROUNDS=8 WAVE_DEEP=6` ahead of the problem text. For such a leading token to count, its left side needs at least two characters, all capitals or underscores, and its right side must be a whole number; only DIR takes a path, wrapped in quotes when it has spaces. These are the parsing rules of `/math-proof:siege` in the math-proof plugin for Claude Code.